In-app surveys in Claude Enterprise collect members' answers about how Claude is helping them. Responses appear as they arrive. They can also be exported as a CSV file, and that export includes each person's email, so each set of answers in the file is tied to the member who gave it.